`enableAllProjectMcpServers` is unset by default in Claude Code, and unset behaves the same way as `false` in interactive terminal sessions: they ask you to approve each pending MCP server defined in a project's `.mcp.json` file. A `false` value doesn't produce a prompt everywhere, because some other sessions connect such a server without asking.

```json
{
  "enableAllProjectMcpServers": false
}
```